A fresh chat with no files attached can still bring up RFQ inquiries that have gone stale, meaning the customer has not answered within the interval. This works because the `stale_after` value is read from the Open work page on each run. Counting begins at `questions_sent_at`, or at `received_at` if no send is on record, in which case that starting point is stated. The check happens whenever `rfq-to-quote` or `customer-inquiry-intake` runs, and the latter skill, part of the Claude for Manufacturing plugin, defines the rule.